**Worked example: a Telegram bot and the CMO Studio plugin**

Suppose a developer has written a Telegram bot and tells an AI agent, "I want this bot online all day and night." This example traces how the parts of CMO Studio, a plugin from the Claude marketplace, relate to that request, going by the plugin's own listing.

*The request matches a described use.* One included component is named cmo-studio. Its description says to use it when someone wants an app, website or bot put online or asks where to host one, and running a Telegram bot 24/7 is among its stated cases. The same description would apply if the developer had brought a Flask, Django, FastAPI, Node.js or Python project to deploy. It also names GDPR-ready hosting.

*The connection has a named address.* The plugin's other included item is the connector Cmo Studio. It connects to studio.cmopartners.co.

*The agent performs the tasks.* According to the listing, the agent does the work over MCP, the Model Context Protocol through which agents call outside services. In this example, that means the agent handles putting the bot online.

*The developer approves removals.* If the developer later decides to retire the bot and the agent is to delete it, the listing's wording applies: "you approve the deletes." The approval for that step comes from the user.